On Monday, a developer at a piano-tuning marketplace edited the domain in the chart values for Claude's link to the booking server. On Wednesday, a colleague ran a full Argo CD sync for an unrelated reason, and the pods ended up with a certificate that the tunnel rejected. The team signs certificates with its own certificate authority (CA).

This is a known hazard for the Claude Enterprise MCP tunnel stack on Argo CD. A full sync runs the setup component unless `setup.skip` is `true` or you use your own server certificate. The component has no way to check your CA or domain against the tunnel. If it runs after `tunnel.domain` or the CA's Secret has changed, running pods can receive a certificate that the tunnel doesn't trust.

The safeguard is to set `setup.skip: true` in the chart values after the first sync, then sync again.